Priya, a junior analyst at a brokerage, has finished tabulating a software company's past results and needs to lay out where its numbers are headed. The report template of the initiating-coverage skill, part of the equity-research plugin in Anthropic's anthropics/financial-services GitHub repository, gives her the layout. It calls for forward projections covering 3-5 years, in a projected financial model whose columns run from 2025E through 2029E, with E marking an estimate. Each dollar line is paired with a percentage line: revenue with growth, gross profit with margin, EBITDA (earnings before interest, taxes, depreciation and amortization) with margin, and free cash flow (FCF) with FCF margin.

```
                    2025E   2026E   2027E   2028E   2029E
Revenue ($M)        [X]     [X]     [X]     [X]     [X]
  Growth %          X%      X%      X%      X%      X%
Gross Profit ($M)   [X]     [X]     [X]     [X]     [X]
  Margin %          X%      X%      X%      X%      X%
EBITDA ($M)         [X]     [X]     [X]     [X]     [X]
  Margin %          X%      X%      X%      X%      X%
FCF ($M)            [X]     [X]     [X]     [X]     [X]
  FCF Margin %      X%      X%      X%      X%      X%
```